An analyst who needs formulas written, data analyzed or a chart created while staying in a workbook can turn to Claude in Excel. A colleague who has to produce a slide deck, or revise an existing one, without leaving the presentation application would use Claude in PowerPoint. Claude Enterprise administrators can recommend one or the other depending on whether the task is spreadsheet work or slide work.